**Testing latency levers together on the Claude API**

A lever that speeds up an agent in isolation may behave differently once it is combined with others. The Claude Cookbook guide "Latency Optimization on the Claude API", published November 2, 2026, handled this with a multivariate test. Two agent loop changes were each switched on or off: prefetch, which saves the agent its first lookup by fetching that data in advance, and bigger pages, an option on the agent's lookup tools. Those four loop variants were crossed with eight model settings: Haiku 5.5 at medium and high effort, Sonnet 5.5 at every effort, and Opus 5.5 with fast mode (a faster output speed at twice the price) at every effort. The result was 32 settings, each run on all 154 tasks for three rounds.

Haiku 5.5 at low effort never entered the test. It had scored 90.4% on the baseline loop, and the gap to the 95% quality bar was too wide for a loop change to close.

Of the 32 settings, 25 reached 95% accuracy. Opus 5.5 with fast mode passed in all twelve of its settings, scoring 96.9–100.0%, and finished tasks soonest, with median (p50) times of 2.3–3.7s and 90th percentile (p90) times of 5.1–7.1s. It also cost the most, about $0.056–$0.080 per task. The only perfect score, 100.0%, came from Opus 5.5 at high effort with fast mode and neither loop change.

No setting was fastest on every latency measure, so each product was ranked by the wait its users feel. A chat agent was judged on p50 time to last token (TTLT), the time to get the entire final response. A phone line was judged on p90 time to first token (TTFT), the time until any response appears. In both cases the fastest setting that met the quality bar won. Latency changes with service conditions, so these figures may not replicate.